**Q: I assumed I'd describe the container setup inline when creating a deployment. Where does that go in the request?**

The container configuration lives in an `environment`, and the deployment refers to it by ID. In the Claude API's Managed Agents beta, the body of Create Deployment (`POST /v1/deployments`) has a required `environment_id` string for this, between 1 and 128 characters long. The environment with that ID defines the container configuration for the sessions created from the deployment.

```json
{
  "environment_id": "YOUR_ENVIRONMENT_ID"
}
```

That fragment goes in the request body alongside the other required fields, which are `agent`, `initial_events` and `name`.